The `thinking-display-titles-2026-12-01` beta header, which Claude Messages API requests send to get thinking titles (short status lines streamed while Claude thinks), is rejected for HIPAA-enabled organizations. Titles aren't eligible for HIPAA readiness, so any request from such an organization that carries the header returns a 400 error. Fixing the request takes two edits: remove the header, and give `thinking.display` a value other than `"titles"`.